Three Google-side gaps can block a call to Claude Models on Google Cloud (Anthropic managed): the project has not enabled `claude.googleapis.com`, the caller holds neither `roles/claude.user` nor `roles/claude.admin`, or the caller requests an organization-level route (a path beginning `/v1/organizations/`) without `roles/claude.admin`. A user-role identity can therefore succeed on model calls yet be refused on organization routes. These are the conditions to inspect when the response status is 403.